**Only humans resolve Claude Security findings, right? I want every resolve event mapped to an employee.**

That mapping will have gaps. A Claude Security finding can be resolved or reopened by a user or by an automated Claude Security process. In the Compliance API feed (`GET /v1/compliance/activities`), both cases appear as `claude_security_finding_updated`. When a process made the change, the `actor` is a system actor whose service field names the process.

The `action` field gives the state change applied to the finding: `"resolved"`, `"reopened"` or `"unspecified"`. Each activity also carries `finding_id`, such as `"find_..."`, for the finding acted on, and `scan_project_id`, such as `"spj_..."`, for the scan project it belongs to. Check the kind of actor before you look up an employee.